**Can one long-running script hold up my outcome evaluation?**

It can. In a Claude Managed Agents session created with `async_tools={"type": "enabled"}`, the agent starts scripts that make tool calls while it keeps working, and an outcome evaluation waits on them. The evaluation goes ahead only when no script is open, or when a stop ends the turn. If a single script is still busy with a slow data export, for instance, the evaluation stays pending even though the agent's other work is complete. When an evaluation seems late, look first for a script that hasn't ended.